**One formatter does not fit both timestamps**

A single date-formatting routine applied to both times of an Access Transparency event can break a rebuilt entry, or leaf, for the Claude Compliance API's beta transparency log. The regenerated text must equal the served text: RFC 3339, UTC, ending in `Z`. One timestamp prints like `2025-07-08T18:40:00Z` when its microseconds are zero and otherwise carries exactly six fractional digits. The other picks the shortest of zero, three, six, or nine digits that loses no nanoseconds. The first is `created_at`, and the second is `accessed_at`.